`zoom_video_sdk_chat_message_interface.h` and `zoom_video_sdk_session_info_interface.h` are the two message interface headers of the Zoom Video SDK for Windows. The API reference in the partner-built Zoom plugin (anthropics/knowledge-work-plugins) groups them under the comment "Message interfaces". Their include lines use the bare file name, unlike the SDK's helper headers, which are included with a `helpers/` prefix.

```cpp
// Message interfaces
#include "zoom_video_sdk_chat_message_interface.h"
#include "zoom_video_sdk_session_info_interface.h"
```